**How much notice did Anthropic give before shutting off Claude Sonnet 3.5, and what were people told to switch to?**

The deprecation was announced on August 13, 2025, with retirement set for October 28, 2025, which is about eleven weeks later. It covered both Claude Sonnet 3.5 model IDs:

- `claude-3-5-sonnet-20240620`
- `claude-3-5-sonnet-20241022`

The recommended migration target was Claude Sonnet 4.5, model ID `claude-sonnet-4-5-20250929`, for improved performance and capabilities.

The schedule held. On October 28, 2025, Anthropic retired the Claude Sonnet 3.5 models, and from then on all requests to them returned an error. Both the June 2024 and the October 2024 snapshots were included, so pinning the later one did not buy extra time.